**Is there a ready-made hookify rule I can look at for catching edits to secret files?**

Yes. The hookify plugin, which lives in Anthropic's GitHub repository anthropics/claude-plugins-official, ships an example rule file at `plugins/hookify/examples/sensitive-files-warning.local.md`. Hookify lets you create custom hooks through lightweight markdown configuration files, without editing `hooks.json`. Each file defines patterns to watch for and a message to show when they match. This particular example defines a rule called `warn-sensitive-files`, and its job is to display a warning when a file that may contain sensitive data is edited.